Rashid does all his Python work in VS Code with the Claude Code panel open. He went looking for add-ons there, saw an empty list, and assumed they only worked in the terminal.

VS Code can install Claude Code plugins directly. In the panel's prompt box he types `/plugins`, which opens **Manage plugins**. When the **Plugins** tab lists nothing, he first goes to the **Marketplaces** tab and adds Anthropic's official marketplace:

```text
anthropics/claude-plugins-official
```

Back on the **Plugins** tab, he searches for a plugin such as `commit-commands` and clicks **Install**. He then picks a scope: **Install for you** for every project on his machine, **Install for this project** to enable it for everyone in the repository, or **Install locally** for himself in this repository only.